Short-lived, identity-provider-issued credentials are the baseline for agents in Anthropic's Zero Trust for AI Agents guide: tokens expire in minutes rather than days and are refreshed automatically. Where resources permit, the guide recommends a Certificate Authority that enrolls agents, issues short-lived certificates and maintains Certificate Revocation Lists or OCSP responders for real-time validation. Organizations without public key infrastructure (PKI) expertise can instead use cloud-native managed identity services and secret management platforms like HashiCorp Vault, which provide automated rotation and centralized revocation.